**Q: Quick one: we lock Claude Desktop to a few project folders, but Claude wrote a plan file somewhere else. Bug?**

If the file is in Claude Code's `plans` folder, that is intended. Claude Desktop v6.28899.2 (2026-11-19) changed the managed key `allowedWorkspaceFolders`, the administrator's list of allowed folders, to make an exception for that folder. In local Code sessions, Claude became able to read plans in the `plans` folder even though it lies outside the listed folders. It also became able to write plans there in Plan mode. The change was stated for local Code sessions, so you don't need to add `plans` to your list for those sessions to use it.